**Testing a prompt once**

Testing once means trying a drafted Claude prompt a single time and deciding that it is good enough. This approach carries a significant risk: the prompt can break in production when users provide unexpected inputs. It is the weakest of the three usual options after drafting a prompt, the others being a few tests with tweaks and scoring through an evaluation pipeline.